**Is there an API call that shows which hosts a Claude Tag Bundle can and can't reach?**

Yes. The Claude API has a beta organization endpoint for Claude Tag called List Bundle Domains. You give it a Bundle's identifier, and it returns the hosts that this Bundle allows or blocks. Each entry in the result is called a Bundle Domain. The list comes back sorted by the `created_at` timestamp with the newest entry first, so recently created entries appear at the top of the first page. Both allowed and blocked hosts come from this one endpoint, so a single listing covers both kinds.